While reviewing his hospital group's desktop settings, Tomasz sees that the block behind gateway single sign-on is marked as deprecated. He wonders whether sign-in is about to break and whether he must rewrite the profile tonight.

He has time. In Claude Desktop on 3P, the deprecated key is `inferenceGatewayOidc`, which names the external identity provider for gateway sign-in. It will keep working, and no end date has been set.

The replacement is `inferenceIdpOidc`, available since version 2.7032.0, used together with this credential kind:

```
inferenceCredentialKind: "external-idp"
```

The condition is timing. Tomasz should switch once every desktop in the fleet is on a release that reads these settings. If some ward computers still run an older release, he leaves `inferenceGatewayOidc` in place, finishes the upgrades, and changes the configuration afterward.